Kwame is designing a budgeting app for Claude and plans onboarding text that says only "click our tile to begin." He is tempted to stop testing what happens when someone simply asks Claude for the app.

He should keep that route working. The tile comes from a global entry point, a mark on a connector tool that lets Claude list an MCP App on the **Artifacts** page, and a user's organization may not have access to entry points. Claude shows no error in that case; the app just isn't listed. People outside the limits for entry points open the app by asking Claude in a conversation. Kwame should also write the marked tool's `description` with conversations in mind, since Claude can call that tool wherever the connector is turned on.